A finance chief hears that the legal team now has an AI plugin for employment matters. The company is about to hire its first employee in a country where it has never operated, and he asks whether the budget line for an external law firm can be dropped.

The README of the Employment Counsel Plugin (`employment-legal`), in Anthropic's anthropics/claude-for-legal repository, points the other way. It lists outside counsel among the plugin's prerequisites and says: "No country-specific or jurisdiction-specific legal advice is produced without outside counsel engagement on any close call or new jurisdiction."

Two conditions trigger this requirement: a close call and a new jurisdiction. A first hire in an unfamiliar country meets the second one. The company should keep the budget and engage outside counsel for that country, because the plugin's outputs are drafts for attorney review.